A Claude Desktop SSH session runs Claude Code on a remote machine, and Desktop handles the sign-in for it. Desktop signs Claude Code in on that machine for the person who uses Desktop. This behavior has an exception: it doesn't apply when the organization runs Desktop on a third-party provider.